**Q: MCP critical fixes have recorded votes, so I figured a security hole patched during hard freeze gets its whole record posted publicly right away. True?**

Not during an embargo. Security-sensitive details of a critical fix to the Model Context Protocol specification follow the project's security disclosure process. The primary release manager still records the vote, decision, and validation results for the fix, but the decision and validation record stays in a restricted channel while the embargo lasts. It is published when disclosure permits.

A critical security vulnerability is one of the things that qualifies a change as a critical fix after hard freeze, the milestone 1 month before an MCP specification release.